A training coordinator asks the developer on her team to send her last week's session recording as a WAV file. The developer's Windows app saved only raw, uncompressed samples in `audio.pcm`.

The app captured that audio through the Zoom Video SDK for Windows, so the conversion shown in the Zoom plugin's "Raw Audio Capture" example applies. The plugin lives in Anthropic's knowledge-work-plugins repository, and for a mono raw PCM file its example uses FFmpeg:

```cmd
ffmpeg -f s16le -ar 32000 -ac 1 -i audio.pcm output.wav
```

The command describes the input as signed 16-bit little-endian PCM (`-f s16le`) at 32000 Hz (`-ar 32000`) with one channel (`-ac 1`), reads `audio.pcm`, and writes `output.wav`. For a stereo capture, the developer would replace `-ac 1` with `-ac 2` before sending the result to the coordinator.